Signed proof of identity is available on demand to code running on Cloud Run, Cloud Functions, App Engine, Compute Engine or Google Kubernetes Engine with Workload Identity. For federation to the Claude API, the code asks for a token with the audience `https://api.anthropic.com` in full format and sets the header `Metadata-Flavor: Google`. The request has to come from within the workload, and its destination is the instance metadata server:

```text
GET http://metadata.google.internal/computeMetadata/v1/instance/service-accounts/default/identity?audience=https://api.anthropic.com&format=full
Metadata-Flavor: Google
```